After installing a self-hosted Claude Managed Agents server for a public library's reading-recommendation agent, a developer searches the settings file for the switch that turns on the console. The file has no such line, and the developer assumes that a step was missed.

No step was missed. Whether the server serves its console is decided by `console.serve`, and the default is `true`. A settings file that never mentions the key therefore serves the console. The matching environment variable is `CMA_CONSOLE__SERVE`.

The key has to be written only to stop serving the console:

```yaml
console:
  serve: false
```

With Docker Compose, put that in `compose.config.yaml` and run `docker compose restart cma-server`. Then check that `docker compose ps cma-server` shows `healthy`, because the restart succeeds even when the server can't start.